# Pull request description: add a sync step for Anthropic's ZDR eligibility list

**Purpose.** Our platform checks which end customers (the companies we serve with Claude) qualify for zero data retention (ZDR). This change fetches Anthropic's eligibility list with the Python SDK. The list comes out in versions, each a full CSV file identified by an `elst_` ID, so the step downloads only when the newest ID differs from the one we stored.

```python
import hashlib
import os

import anthropic

client = anthropic.Anthropic()


def sync(stored_id):
    page = client.beta.user_profiles.eligibility_lists.list(
        policy="efs_edc_20261119",
        limit=1,
    )
    for version in page.data:
        if version.id == stored_id:
            return stored_id
        file = client.beta.user_profiles.eligibility_lists.download(version.id)
        file.write_to_file("eligibility_list.csv")

        with open("eligibility_list.csv", "rb") as f:
            digest = hashlib.sha256(f.read()).hexdigest()
        size = os.path.getsize("eligibility_list.csv")
        if size != version.file.size_bytes or digest != version.file.sha256:
            raise RuntimeError("Size or hash differs: download the whole file again")
        return version.id
```

**Notes for reviewers**

- No beta header appears in the code. Both calls require the `platform-efs-attestation-2026-11-05` beta, and the SDK adds it (the CLI does as well).
- These endpoints exist only on the Claude API. Although some of our inference runs on a cloud platform, this job must use our organization on the Claude API.
- The listing entry also has `type` (`eligibility_list`), `policy` and `created_at`, and the response includes `next_page`. The function doesn't read them.
- Nothing may consume the CSV until both the size and the SHA-256 hash agree with the listing. On a mismatch, the whole file is fetched again.
- Any retry wrapper has to respect the limit of five downloads a minute per organization. Exceeding it returns a 429 error, which means waiting 60 seconds.

**Follow-up.** When `sync` returns a new ID, rerun matching for end customers who previously had no match.